Suppose a build takes several minutes, and you want Claude to use that time: calling your other tools, keeping the user informed about what's going on, and replying if the user writes again. On the Messages API, all three become possible when the build's call runs through async tools, the feature in which your application responds to a slow tool call at once and delivers the outcome afterward. It's stable on select models, Claude Sonnet 5 among them.